**Q: Where does the script go in a `javascript_exec` call, and how is the tab chosen when several are open?**

In the Claude API's beta browser toolset, the input for `javascript_exec` is a `BetaBrowserJavaScriptExecInput` object with two fields. The script goes in `text`, a string holding the JavaScript to execute in the page context. The tab is chosen by `tab_id`, which is optional and may be a string or null. Leaving `tab_id` out means the code runs in the active tab.

This input has no `tab_id`, so it acts on the active tab:

```json
{ "text": "1 + 1" }
```

To act on a different tab, the input also carries that tab's identifier as the `tab_id` string.